**After I call pause on a Managed Agents deployment, I assume I just get an empty acknowledgment. Is there anything to parse?**

There is a body to parse. The Claude API's Pause Deployment endpoint, `POST /v1/deployments/{deployment_id}/pause` in the Managed Agents beta, answers with a 200 response containing a `BetaManagedAgentsDeployment` object. That object is the deployment itself, meaning the configured instance of an agent along with its environment, credentials, initial events and optional schedule.

You can recognize it by `"type": "deployment"` and an `id` such as `depl_011CZkZcDH3vPqd7xnEfwTai`. The JSON also carries fields like `name`, `status`, `paused_reason`, `schedule` and `updated_at`, so your code receives the deployment's details directly from the pause call.